**How srt-proxy reports parent refusals and silent hosts**

`srt-proxy`, Anthropic Sandbox Runtime's standalone HTTP proxy, handles two failures in specific ways when `--parent-proxy` routes its traffic through an upstream proxy. If the parent refuses a request, the client is told: the response quotes the parent's status line both in its own status line and in its body. If a tunnel is open but the destination host takes over 30 seconds for the TLS handshake, `srt-proxy` gives up on it and the request gets a 502.